An owner at a research firm hears that other Claude Team customers now start every task in a single chat that runs code and handles files when needed. He tries to enable the same thing and finds he can't. His organization uses zero data retention (ZDR).

ZDR is the reason. The new unified Claude experience, listed in Organization settings as Chat and Cowork unified, isn't available yet to organizations with zero data retention, and their owners can't turn that setting on. His staff keep using chat and Cowork separately, as they do today. The rollout dates don't apply to ZDR organizations either: neither the December 1, 2026 default-on date nor February 1, 2027, when the separate chat and Cowork experience ends for other Team organizations.